Fatima's self-hosted agent tidies documentation folders. It must read, search and edit files, and she has begun writing those tools by hand. Her worker machine has no sandbox, so she is wary of shell access.

The Anthropic Go SDK already includes them for managed-agents sessions. The package `github.com/anthropics/anthropic-sdk-go/v2/tools/agenttoolset` holds the standard `agent_toolset_20260401` tools (`bash`, `read`, `write`, `edit`, `glob` and `grep`), along with `AgentToolContext` for the workdir and skills, and the skill-download helper. The call `agenttoolset.BetaAgentToolset20260401(env)` returns the tools as a plain `[]anthropic.BetaTool`, which she can filter or extend with her own tools.

The file tools confine themselves to the workdir, are symlink-aware and are safe without a sandbox. `bash` is unrestricted and should run inside one. Fatima can either filter `bash` out of the slice or move the worker into a sandbox.